**Q: A colleague told me that Planning Center for Claude has nothing for lists or workflows, just people lookup. True?**

Your colleague is mistaken. The Planning Center listing in the Claude marketplace does have `people_search`, but it also names tools for lists, workflows and fields, two apiece. The list tools are `people_lists` and `people_list_results`. For workflows there are `people_workflow_cards` and `people_workflow_categories`. The field pair is `people_field_data` and `people_field_definitions`. All six carry the `people_` prefix and are among the nineteen tools in that family. None of the six has a name ending in `_create`, a suffix that appears only on `people_form_submissions_create` and `people_notes_create`.